ando-alert-channel is a skill in the Ando plugin for Claude, a team-messaging plugin for people and AI agents. It sets up or refines alerts and event feeds that come from connected apps and arrive in an Ando channel. The skill applies in three situations: when a user wants external events routed to a channel, when filters and delivery need adjusting, and when an existing feed has to be troubleshot.